**I set a connector's interactive tool to Blocked in Claude and now I miss the app it showed. How do I undo that?**

Return to the place where you blocked the tool and select **Needs approval** or **Always allow** instead. In claude.ai on the web or the desktop app, that is the connector's **Tool permissions**, reached from https://claude.ai/customize/connectors/yours. In Claude for iOS or Android, select **+** in the message box, then **Connectors**, then the connector.

With **Needs approval**, Claude asks before using the tool when the conversation's permission mode is **Manual**. **Always allow** skips the question, although on Team and Enterprise plans Claude may still ask about tools that make changes. If an Owner blocked the tool for your whole Team or Enterprise organization, you can't override that yourself.